**Worked example: a first session with the local GitHub connector and an OAuth app**

An admin deploys Claude Desktop on third-party inference and registers a GitHub OAuth app with device flow enabled. The `managedMcpServers` entry for the built-in GitHub server is minimal:

```json
{
  "name": "GitHub",
  "server": "github",
  "clientId": "OAUTH_APP_CLIENT_ID_FROM_STEP_1"
}
```

**Sign-in.** A developer, Priya, opens the GitHub connector for the first time. Because the entry has a `clientId`, Claude Desktop shows her a short code and launches GitHub's device-authorization page in her system browser. She enters the code, looks over the requested access, and approves.

**What the token permits.** No `scope` is set, so the defaults apply: `repo read:org read:user`. The `repo` scope gives read and write access to repositories that Priya can reach. An admin who wants read-only sessions would add `readOnly` or a restrictive `toolPolicy`; limiting the token itself takes a narrower `scope` list or a GitHub App with minimal permissions.

**A write outside Auto mode.** Priya asks for a change that needs a write tool. The entry has no `toolPolicy`, so Claude asks her before each such call, and the prompt can offer an approval that lasts for the rest of the task. If the admin added an `allow` for `"issue_*"` to reduce prompts, nothing would change, since a narrower wildcard like that covers no write tool.

**The same request in Auto mode.** On Claude Desktop 19.39161.1 or later, a task in Auto mode can call write tools without prompting her, even irreversible ones such as `merge_pull_request` and `delete_repository`. An admin who wants the prompt kept must set that up before devices update to that version.